Polling for fresh events through Anthropic's Compliance API works with a short delay: something that just happened in the organization becomes queryable within 1 minute. Code that treats this bound as universal will be wrong in two cases. Security posture activities can arrive later than that, and so do some activities in the Activity Feed whose type is `ccr_session_deleted`.